**Why omitted multiagent settings can return to their defaults**

After an agent update in Claude Managed Agents, a beta feature, `multiagent` settings that the request left out may be back at their default values. That happens when the API treats the request's block as a full replacement, so such a request must spell out every setting worth keeping. Merging applies only when the saved block and the incoming block are both `multiagent_20261001`. Full replacement applies whenever either of the two has the type `coordinator`.